**Q: We route traffic across several Claude models and keep a hand-maintained list of which ones take `thinking: {type: "between_tools"}`. Is there something less brittle?**

Yes, the Models API reports it. On October 15, 2026, the Models API gained the field `capabilities.thinking.types.between_tools`, which shows whether a given model accepts `thinking: {type: "between_tools"}`, the setting that turns off up-front thinking. Both the list endpoint and the single-model endpoint include it:

```
GET /v1/models
GET /v1/models/{model_id}
```

A router can call the list endpoint to learn about every model at once, or look up one model by its ID, and then send the `between_tools` setting only to models that report support for it.